**Pointing Claude at a file that is already online**

Sofia works on a real estate listings site. Her Java job downloads each property photo and brochure from the company's web server only to send the contents on to Claude, and she would rather hand over the web address.

Anthropic Java SDK 0.5.0, released on 2025-02-27, added URL source blocks for images and PDFs. A source block tells the API where an image or document comes from, and a URL source block gives that location as a URL. The same release allowed omitting the params object when no params are required, so calls without required parameters no longer needed an empty object.

Sofia upgrades from 0.4.0 to 0.5.0, supplies her photos and PDF brochures as URL source blocks, and removes the download step and the empty params objects.